Beyond one-off fixes, the text editor tool can become part of a developer's regular workflow. The tool lets Claude view, create and edit text files, and it can be built into an IDE or other development tools. It can also support file format conversion, with Claude helping to convert files from one format to another, and automated documentation, with workflows set up for Claude to document code automatically.